**A 404 caused by the model's name**

A hobbyist writing a chess-commentary bot typed the model name from memory into his Python script. He is signed in to AWS, yet the run ends with `NotFoundError`.

When Anthropic's Python SDK raises this error for Claude in Amazon Bedrock, AWS answered with status 404, meaning it couldn't find something the request named. A status is the number a server sends back to say how a request went. The thing to check is the model ID, the string that names the model.

Model IDs in Claude in Amazon Bedrock start with `anthropic.`, and he had left that prefix off. For Claude Sonnet 5, the ID must read exactly `anthropic.claude-sonnet-5`:

```python
from anthropic import AnthropicBedrockMantle

client = AnthropicBedrockMantle(aws_region="us-east-1")

message = client.messages.create(
    model="anthropic.claude-sonnet-5",
    max_tokens=1024,
    messages=[{"role": "user", "content": "Hello, Claude"}],
)
```

He corrects the line and runs the script again.